A sheet-music arranging assistant used to slide a cache marker forward each turn, taking it off the old message and putting it on the newest. After the developer adopted message threads, that trick had nowhere to run, because earlier messages are no longer resent.

Message threads are a Messages API beta (header `message-threads-2026-08-12`) that stores the conversation on the server. A `cache_control` breakpoint stays where you sent it; you can't move or remove it later in that thread. To cache each turn, send a top-level `cache_control` on every request, which the API applies to the last cacheable block of that request's `messages`.

Hand-placed breakpoints on message blocks need care at replay, when you resend your own copy in a new create request, for example after a 404 `thread_not_found`. Strip them from earlier messages and keep one on the last block. The limit is 4 per request with `thread`.